**Decision guide: how a portfolio-rebalance-review run closes, by what actually ran**

The portfolio-rebalance-review skill in Anthropic's Claude for Financial Advisors plugin tells Claude to offer only follow-up directions the run can deliver. Step 2b, mentioned below, runs an analytics platform's risk and stress-test analytics on a saved portfolio.

**The advisor wanted analysis only.** No draft plan or rationale memo exists, so neither is offered as something to go deeper into. The export question covers the drift analysis, converted to Word/PDF if the advisor asks.

**The analytics platform isn't connected.** Step 2b didn't happen, so the file has no Risk & Scenario Analysis or Further reads. Claude presents the analytics as something that could be run, not as something waiting to be shown.

**The advisor didn't agree to the save.** Claude offers neither the analytics nor anything that reads them. In place of the usual report of what was saved, it says verbatim: "[platform]'s risk and stress-test analytics aren't in this review: they run only on a saved portfolio, and nothing was saved there without your OK."

**The platform's security search failed.** The verbatim line is: "[platform]'s risk and stress-test analytics aren't in this review: its security search failed, so no position could be keyed and nothing was saved."

Those two lines are the only places the review explains the missing analytics; "Nothing was saved" by itself omits the reason.

**Every step ran.** Besides the Executive Summary and drift analysis table, the file holds the Step 2b sections, the Step 4 draft plan with tax impact summary followed directly by the before/after allocation comparison, the Step 3 model mapping table, and the Step 5 memo from `templates/rebalance-rationale-memo.md`. The export question then offers the plan in Excel and/or the memo in Word/PDF.